**Q: When someone shares a Smart Report, can I tell whether recipients get the version that names individual members?**

Yes. Claude's Compliance API records sharing changes as `claude_insights_report_sharing_updated` activities in `GET /v1/compliance/activities`. Each one carries `report_id`, the Smart Report (an aggregate analysis of organization usage) whose sharing changed, and a required boolean, `attributed_view_allowed`.

That boolean describes the state after the change: whether the members the report is shared with may open the rendering that attributes findings to individual members.

```json
{
  "type": "claude_insights_report_sharing_updated",
  "report_id": "insr_01HX...",
  "attributed_view_allowed": false
}
```

In this excerpt, which omits other fields, `false` means that recipients may not open the attributed rendering after this change.